**What a Claude-built visualization suite does**

A visualization suite is a set of outputs, such as an Excel dashboard and a PowerPoint presentation, that Claude creates from an organization's program data. It surfaces the impact stories already contained in that data and presents them in formats that serve three groups. Board members can understand the results at a glance, donors find them inspiring, and funders see them as evidence of the organization's capacity. Code execution and file creation must be enabled in Claude's settings for working Excel dashboards.